The Windows message loop is what the Zoom plugin's "Common Issues" guide for the Zoom Video SDK on Windows names as the missing piece when SDK callbacks don't fire. A typical case is `joinSession` returning success while the `onSessionJoin` callback never runs. The guide's fix is a loop that pulls messages with `PeekMessage`, passes each one to `TranslateMessage` and `DispatchMessage`, and then pauses with `Sleep(10)` before checking again.

```cpp
while (!done) {
    MSG msg;
    while (PeekMessage(&msg, NULL, 0, 0, PM_REMOVE)) {
        TranslateMessage(&msg);
        DispatchMessage(&msg);
    }
    Sleep(10);
}
```